`doceditor` is a skill in ONLYOFFICE Developer Tools, a plugin listed in the Claude marketplace. It gives guidance on the ONLYOFFICE Document Editor's own API contract, for v8.2.0 and later. Its topics include embedding the editor via `DocsAPI.DocEditor`, assembling the payload of `config`, `document`, `editorConfig` and `events`, and implementing the `callbackUrl`.